A finance analyst named Helen is asked to approve a change that makes the company's earnings call summaries generate more quickly on Claude Opus 5.5. The engineer's estimate raises only the output line of the budget, and she wants to check that.

The estimate is too low. Fast mode on the Claude API (a beta, requested with `speed: "fast"` and `fast-mode-2026-02-01`) multiplies every token rate by 2.0: input, cache write, cache read and output alike. That multiplier comes from the list prices of October 16, 2026, used in the Claude Cookbook's latency optimization notebook. For Opus 5.5, the rates per million tokens go from $4.00 to $8.00 for input, $5.00 to $10.00 for cache writes, $0.20 to $0.40 for cache reads and $20.00 to $40.00 for output. For the same token counts, Helen should double the whole figure.